`max_tokens`, spelled `maxTokens` in the Java and PHP SDKs and `MaxTokens` in the C# and Go SDKs, should be at least 16,000 when Claude Opus 5.6 writes a summary for compaction, which is in beta. The minimum rises when effort, the main control for how much the model thinks, is `xhigh` or `max`. At those two levels, use at least 64,000 and stream the response.